How to get JSON from Claude Fable 5.2 after leaving Claude Opus 4.5 or earlier depends on whether the organization uses customer-managed encryption keys. If it does, leave both format parameters out and check the JSON in application code. Otherwise, move the setting from `output_format` to `output_config.format`. SDK spellings vary: C# and Go use `OutputConfig.Format`, Java and PHP use `outputConfig.format`, and Ruby adds a trailing underscore, `output_config.format_`.